**Full-feed ingestion and Security posture activities**

The Activity Feed of Anthropic's Compliance API is read with `GET /v1/compliance/activities`. Among its entries are Security posture activities, whose type is `org_security_control_attestation_updated`. Each one records a change to an attestation, which is a person's recorded statement about a security control (one recommended setting or practice).

A team that already pulls the entire feed does not need a new filter to obtain these entries. They arrive with everything else, unless the requests carry an `activity_types[]` filter that excludes them. Receiving the entries does not settle whether they are all stored, however, and a full-feed pipeline has two properties to verify.

The first is tolerance of unfamiliar data. When the handler meets a `type` it has never seen, or a field value outside the ones it knows, it should pass the activity along. This rule covers the values inside Security posture activities as well, such as those in `control`, `action` and `status`.

The second is handling of late arrivals. The feed's usual indexing lag is 1 minute, but any Security posture activity can become queryable later than that, carrying a `created_at` that is already in the past. A reader that only moves forward, whether by cursor or by an advancing `created_at.gte`, has gone past that timestamp and never sees the activity. Reading the feed unfiltered does not change this, because the gap comes from the direction of reading. The remedy is a pair of overlapping reads: a 4-hour look-back on every run, and a 15-day look-back once a day.